# Design note: an activity log built on Claude Code hooks

**Purpose.** Record subagent work and notifications from Claude Code sessions, using three hook events that each pass JSON to a handler. The fields below come in addition to the common input fields.

| Event | Fields to store |
| :- | :- |
| `SubagentStart` | `agent_id` (unique subagent identifier), `agent_type` (the agent name matchers filter on, such as `Explore`) |
| `SubagentStop` | `stop_hook_active`, `agent_id`, `agent_type`, `agent_transcript_path`, `last_assistant_message` |
| `Notification` | `message`, `notification_type`, optional `title` |

**Starts are not unique.** Spawning a subagent with the Agent tool fires `SubagentStart`, and so does resuming a subagent, and so does each new message handled by an in-process agent team teammate. The log appends a row per event instead of treating a start as a new subagent.

**Stops include internal agents.** `SubagentStop` runs when a subagent has finished responding, and also when one of Claude Code's internal agents finishes, such as those for prompt suggestions or `/btw` side questions. Such rows carry the agent name the session runs as, such as one set with `--agent` or the `agent` setting, or an empty `agent_type` when the session has none. The column therefore accepts empty strings.

**Transcript links.** A stop row links to `agent_transcript_path`, the subagent's own transcript in a nested `subagents/` folder, for example `~/.claude/projects/.../abc123/subagents/agent-def456.jsonl`. The `transcript_path` value is the main session's transcript and gets its own column. `last_assistant_message` is stored as the text of the final response.

**Notifications.** A row might hold the message "Claude needs your permission" with the type `permission_prompt`. The `title` column is nullable.